A thread in a budgeted Claude Managed Agents session can look as if it finished normally even though the session has paused for cost. This happens when one last model request both completes the thread's turn and pushes spending past the cap. The thread then shows `stop_reason: end_turn`, and the session shows `budget_reached`. For reliable detection, ignore per-thread stop reasons and key on the `stop_reason` of the session-level `session.status_idle` event.